**Fields of an error `tool_result`**

A `tool_result` block that reports a failed tool execution to Claude travels in a `user` message of the Claude Messages API. `tool_use_id` repeats the `id` of the `tool_use` block that made the call. `content` holds the error message that the tool produced. `is_error` is set to `true`.

```json
{
  "role": "user",
  "content": [
    {
      "type": "tool_result",
      "tool_use_id": "toolu_01A09q90qw90lq917835lq9",
      "content": "ConnectionError: the weather service API is not available (HTTP 500)",
      "is_error": true
    }
  ]
}
```